**Sprint retrospective: why the remote MCP integration slipped two days**

*Background.* Our team planned to let Claude use tools from an outside company's remote MCP server, a third-party service that exposes tools remotely through the MCP protocol. Developers on the Claude API reach such servers with the Anthropic MCP connector API.

*What happened.* Renu went straight to the company's connection instructions on Monday morning. Partway through she found that nobody on the team had authentication credentials for the server, and the request for them took until Wednesday. While waiting, she tried to make progress from notes written for a different company's server, and that work was discarded.

*What we got wrong.*

- We began at the last step. Two preparations belong ahead of the connection instructions: reviewing the chosen server's documentation and securing the necessary authentication credentials. We had done neither.
- We assumed that setup notes transfer between servers. Connection instructions are server-specific, and the company providing the server is the one that supplies them.

*What went right.* Before the sprint, Marcus had read the provider's security practices and terms, and the team had agreed that it trusted the server. That check is the user's job, and Anthropic's guidance is to do it before connecting and to connect only to trusted servers.

*Changes for the next integration.* Tickets will follow this sequence:

1. Review the documentation for the specific server.
2. Make sure the authentication credentials are in hand.
3. Follow the connection instructions that the server's company provides.

A ticket moves to step 3 only when the first two are marked done.